The Data Engineering plugin from the Claude plugin marketplace authors new Apache Airflow DAGs, Airflow's pipeline definitions, through a guided workflow of six steps: Discover → Plan → Implement → Validate → Test → Iterate. The plugin also has built-in validation commands, which its listing says catch errors before the user deploys.